An estimator at a make-to-order shop has a new request for quote on her desk and wants a view on whether to price it, but she wants to keep the call herself. The `customer-inquiry-intake` skill in the Claude for Manufacturing plugin, kept in the anthropics/claude-plugins-official repository, is designed for that arrangement. Step 4 of its bid/no-bid reference is titled "Recommend, never decide."

The step allows two outputs, `bid` or `no_bid`, and either one comes with reasoning. That reasoning is meant for the estimator to read, and she is free to disagree with it. She receives a recommendation with its grounds written out, weighs those grounds against what she knows, and makes the decision on the inquiry herself.